One thousand workspaces is the most that a single list can hold for an OpenTelemetry destination registered through the Claude API. Within that limit of 1,000, small changes are made by adding or removing workspaces individually. Swapping out every entry at once is done by updating the destination, which replaces the entire list:

```
POST /v1/organizations/telemetry_destinations/{destination_id}
```

The cap and both editing methods apply to the workspace list of an `include` or `exclude` telemetry destination.